A permission rule that asks before `git push`, or a shell-command hook supplied by managed settings, an agent, or a skill, can keep Claude Code's `/ship` from committing and pushing on GitLab, Bitbucket, or Azure DevOps. Claude may offer to push after its review; in that case you accept, create the merge request or pull request, and run `/steward` so that Claude follows up on it. Otherwise the push is yours to make, and certain hooks also prevent that follow-up, called a watch. The message for this case contains `A permission rule or a hook in this session applies`.